**The usual cause of large mismatch counts**

Most large mismatch counts between plant datasets come from time periods that do not line up, according to Anthropic's manufacturing plugin guidance. Joining a production export for 1–31 August to an ERP pull running from 1 August to 3 September, for instance, produces mismatches that reflect no real discrepancy. Comparing the covered periods is therefore meant to be the first check, and non-overlapping periods are not to be joined. The rule appears in "Absent is not zero, and stale is not current," shared across Claude for Manufacturing.